**Q: Is there a way to keep some capacity warm with the Claude Code self-hosted orchestrator, so runners exist before sessions arrive?**

Use `--min-idle <n>`. The orchestrator then spawns standby runners ahead of demand to keep at least N idle session slots free. The default is `0`, which turns pre-warming off.

Note that N counts session slots, not runners. Combine it with `--exit-if-unused-min`, a flag on the runner, not the orchestrator, so surplus standby runners reclaim themselves. Also check whether you use the orchestrator's `--hook-label` flag, which passes session labels to the `spawn-runner` hook: it requires `--min-idle 0`, so it can't be used with pre-warming. Self-hosted environments are a public beta on Team and Enterprise plans.